**Q: How do I write a test case for something that happens deep in a shopping conversation? Do I replay the whole chat?**

Anthropic's commerce agents guide (September 2, 2026) recommends evaluating snapshots, not conversations. The model's API is stateless, so output is a function of the system prompt, the tools, and the messages array, and any state a conversation can reach can be built directly. You construct the test state, append the test user message, and let the agent run from there. Then grade the outcome: the final state and the rendered response, including the arguments of the last write. In most cases the guide advises against grading the path the agent took, since those test cases are brittle and restricting.